High-freedom instructions in an Agent Skill are text-based: they give Claude general direction rather than an exact script. They fit when multiple approaches are valid, when decisions depend on context, and when heuristics guide the approach. A code review process is a typical case:

```markdown
## Code review process

1. Analyze the code structure and organization
2. Check for potential bugs or edge cases
3. Suggest improvements for readability and maintainability
4. Verify adherence to project conventions
```

The matching analogy is a robot in an open field with no hazards, where many paths lead to success.